**`clear_at`, `output_config` and optional `content` in Python beta messages**

`clear_at` and `output_config` are keys of `BetaSystemMessageParam` in the Anthropic Python SDK v2, so type checking disallows them on user or assistant messages. That system type also makes `content` optional, which leads pyright to report `message["content"]` when `message` is a `BetaMessageParam`. Either confirm first that `message["role"]` is not `"system"`, or read the value safely:

```python
content = message.get("content")
```

Both changes concern type checking only and apply just to the beta types.